Developers on Oleg's team already use Claude Code through the company's gateway in front of Azure AI Foundry. Product managers now want the desktop app on the same route, and Oleg is guessing at the address format and wondering whether the resource name can be dropped.

No guessing is needed. In Claude Desktop on 3P, the key `inferenceFoundryBaseUrl` (the full base URL of a gateway or proxy in front of Foundry, available since version 2.110.0) takes the same value that he would give Claude Code as `ANTHROPIC_FOUNDRY_BASE_URL`. He copies that value over unchanged, path included.

The resource name stays. `inferenceFoundryResource` is still required when the base URL is set, and it should name the resource behind the gateway. Because requests carry the app's Foundry credential, the URL should point only at a gateway or proxy that the company runs.